`client.beta.sessions.events.send` posts events to a Claude Managed Agents (beta) session from the Python SDK. Given an event of type `user.message` whose `content` holds a text block, it delivers a user message to the agent:

```python
def send_message(text: str) -> None:
    client.beta.sessions.events.send(
        session_id,
        events=[{"type": "user.message", "content": [{"type": "text", "text": text}]}],
    )
```

Here `client` is an `Anthropic()` instance and `session_id` is the session's ID. When async tools are on for the session, the call also works while a custom tool call is still running.